Claude Cowork is a desktop application in which Claude completes multi-step projects by working across local files and connected apps. It can read and write local documents, call connected services such as Google Drive, Gmail, Box and Asana, and coordinate work across those files and apps. According to Anthropic's guide "Claude for the financial industry," suitable projects include building a pitch book, reconciling a month-end close and preparing a board packet.